A grayed-out Auto entry in a Claude Code cloud session on claude.ai/code means the selected model doesn't support auto mode, the permission mode in which a classifier model reviews actions in your place. If Auto is missing altogether, your organization has turned it off. The other two choices there are Accept edits and Plan. Looking for Bypass permissions won't succeed, because cloud sessions don't have that mode.